A self-test request asks Claude to invent sample questions and answer them from a knowledge base that the prompt supplies. Its purpose is to check that Claude understands how to use that knowledge base. Anthropic's IT support prompt closes with one:

```text
Write some test questions for yourself and answer them using the knowledge base, just to make sure you understand how to use the knowledge base properly.
```

The sample reply posed two scenarios, a forgotten email password and working from home, and answered each from the matching entry.